The personal AI value document in Claude Academy's AI Fluency for K-12 Educators course is drafted from earlier coursework. The educator pulls up their context document, which they began in the lesson The 4D Framework and extended with ethical commitments in the lesson Ethics & responsible AI use. They then ask AI to turn that material into a short, clean value document.